The iMessage plugin for Claude Code limits where changes to its access control can come from. Such changes, which its marketplace listing calls "access control mutations," can happen only through direct terminal invocation. An incoming message can never make them. According to the listing, this design prevents prompt-injection attacks: the text of a received iMessage has no way to alter who may reach the assistant.